`iq_conversation:write` and `iq_conversation:write:admin` are Zoom classic OAuth scopes that cover the Zoom IQ APIs for changing conversations. As listed in the Zoom plugin's `classic-scopes.md` file, they include two ways to add a conversation: by file ID or download URL, and by meeting record URL or meeting UUID. They also cover updating a conversation's host ID to a new host ID, and deleting a conversation; both of those operations identify the conversation by its conversation ID.